Mariana Ozturk builds a tutoring agent that keeps notes on each course in a memory store. Every night her script copies the notes into a dated folder, so that she can see later how they changed. The folders are piling up, and they miss any change that was made and undone within one day.

The Claude API already keeps this history. List Memory Versions, a beta endpoint, returns the version history of a memory store, where each memory version records one creation, modification or deletion of a memory. The route is:

```
GET /v1/memory_stores/{memory_store_id}/memory_versions
```

The one path parameter, `memory_store_id`, is the ID of the store whose history she wants, a string of the form `memstore_...`. Mariana puts her store's ID in the path and sends the beta header `anthropic-beta: agent-memory-2026-07-22` with the request.